**Q: When I archive a Managed Agents session on Amazon Bedrock, does the response only reference the agent by ID? I'd like to log which model and system prompt it had.**

It gives you more than an ID. In the example session returned by the beta Amazon Bedrock Archive Session endpoint, the `agent` field embeds the agent's configuration: `id`, `name`, `description`, `system`, `model`, `mcp_servers`, `multiagent`, `skills`, `tools`, `type` and `version`. The system prompt is in `agent.system`. The model is an object with four fields:

```json
"model": {
  "id": "us.anthropic.claude-sonnet-5-5",
  "effort": {
    "type": "low"
  },
  "inference_geo": "inference_geo",
  "speed": "standard"
}
```

For your log, read `agent.model.id` and `agent.system`. The example's `agent.version` is `1` and its `agent.name` is "My First Agent".